Ending every session with a commit is one of the primitives that Anthropic demonstrates for long-running agents in Claude Code. The behavior is implemented as a native hook, a script that ships in the `.claude/` folder meant to be copied into a project. In the repository anthropics/cwc-long-running-agents, that script is named `.claude/hooks/commit-on-stop.sh`.